Suppose you operate self-hosted Claude Managed Agents and want a smaller portion of each tool result kept on your server. Results from Model Context Protocol (MCP) servers, which supply agents with tools for other systems, can take as much as 8 MiB in storage. To cut that amount, open the MCP server settings and reduce the value of `mcp.max_result_bytes`.